**Unresponsive hotkeys in a Claude Code mod's pane or band**

One reason a Claude Code mod's hotkeys go unanswered is that keyboard focus is somewhere other than the mod's pane or its band above the prompt. Ctrl+X followed by Tab fixes that, and in fullscreen rendering a click on the pane or band works as well. A mod author who wants the pane focused from the moment it appears should open it from a command with `focus: true`.